`"unreadable"` is the `type` of the Unreadable object, which can fill the `purview_sensitivity_labels` field of a `claude_file_text_extracted` activity in the Compliance API feed at GET `/v1/compliance/activities`. It reports that no Microsoft Purview sensitivity label could be read and that the file itself was the reason. Two examples of such a cause are a damaged file and a file in an older Office format such as .doc.

```json
"purview_sensitivity_labels": {
  "type": "unreadable"
}
```